`WorkloadIdentityCredentials` takes five arguments in this Anthropic Python SDK example of Workload Identity Federation on Google Cloud. `fetch_google_identity_token` is a function returning a fresh Google identity token. Three IDs are read with `os.environ[...]`, while `ANTHROPIC_WORKSPACE_ID` is read with `os.environ.get`. The resulting client calls the Claude API normally.

```python
import os
import anthropic
from anthropic import WorkloadIdentityCredentials

client = anthropic.Anthropic(
    credentials=WorkloadIdentityCredentials(
        identity_token_provider=fetch_google_identity_token,
        federation_rule_id=os.environ["ANTHROPIC_FEDERATION_RULE_ID"],
        organization_id=os.environ["ANTHROPIC_ORGANIZATION_ID"],
        service_account_id=os.environ["ANTHROPIC_SERVICE_ACCOUNT_ID"],
        workspace_id=os.environ.get("ANTHROPIC_WORKSPACE_ID"),
    ),
)

message = client.messages.create(
    model="claude-opus-5-6",
    max_tokens=1024,
    messages=[{"role": "user", "content": "Summarize today's deploy"}],
)
```